Remove a Telemetry Destination Workspace is a Claude API organization endpoint that takes one workspace off a telemetry destination's workspace list. It uses the `DELETE` method on a path that identifies the destination through `{destination_id}` and the workspace to remove through `{workspace_id}`.

```
DELETE /v1/organizations/telemetry_destinations/{destination_id}/workspaces/{workspace_id}
```

The path is identical to the one used by Add a Telemetry Destination Workspace, which sends `POST` instead of `DELETE`.